Claude-issued auth is the beta identity source in Enterprise-managed auth (Claude Team and Enterprise plans) that signs members in to connectors without an identity provider. It works only with connectors whose provider supports it. The beta includes Amplitude, Apollo.io, Atlassian, Datadog, Dropbox, Figma, Granola, HubSpot, Linear, Mixpanel, Notion, PagerDuty, Semrush and Supabase.